Dynamic workflows in Claude Code can stay off even after you have tried to enable them for yourself. An organization's workflows policy, or a `disableWorkflows` value of `true` that reaches you through a settings file such as managed settings, outranks the personal switch. That switch is `enableWorkflows`, and setting it to `true` can't reverse anything else that currently turns workflows off.